**Control over Claude's purpose**

Either your customers or your product ends up choosing what Claude gets used for. Customers hold that choice when their access resembles general API access, with open-ended instructions going in and open-ended output coming back; Claude Platform calls such an offering promptable. The product holds it when it dependably restricts instructions, output, or the two together, and the offering is then called non-promptable.